Two volume figures describe the scale of one Claude-powered platform for knowledge work: 10,000+ autonomous workflows per week and over 100k assets created or edited per month. The assets include email, pptx, xlsx and docx files, among other types. Both numbers are totals across the customer base of Athena Intelligence, and both come from the case study Anthropic published on that company.